# Four mistakes in async tool agents, and their fixes (Python)

These mistakes concern applications that use async tools on the Claude Messages API. There, a slow call is answered with `status: "running"` and its real result is sent later, while Claude goes on working and reading text that an attacker may have influenced.

**Mistake 1: the refund tool trusts its arguments.** A tool that accepts `approved` and `payee` from Claude lets injected text supply both. Give `issue_refund` only the refund's ID and let your function do the lookups:

```python
def issue_refund(refund_id):
    if not approvals.get(refund_id):    # your own records
        return "failed", "No approval found for this refund."
    payee = refunds[refund_id].payee    # looked up, not sent by Claude
    pay(payee, refund_id)
    return None, "Refund issued."
```

When the first value is `"failed"`, send the `tool_result` with `status: "failed"`. Leave `is_error` off that block, since a block can't have both fields.

**Mistake 2: raw third-party text goes into a result.** Before inserting it, turn `<` into `&lt;` and `>` into `&gt;`. This lowers the prompt injection risk without removing it.

**Mistake 3: everything gets escaped.** Text that Claude must see exactly, such as source code that it edits, should go through unchanged.

**Mistake 4: a relayed customer message is sent bare.** When the application forwards outside text in a `user` message, its code should say where the text came from, and the text shouldn't be sent as a `user` message by itself.